Birdwatchers in many regions use a sightings assistant whose setup script creates one agent per region. Most succeed, but a few return a 400 although the hostnames follow every formatting rule.

Claude Managed Agents also rejects `web_search` and `web_fetch` settings for provider-dependent reasons. The check happens together with format validation: on agent create or update, and on session create or update that supplies `tools`. Three cases trigger it:

- a listed domain that Anthropic's crawler may not access
- a `user_location.country` that is unsupported, with a message ending `not a country the search provider supports`
- a `timezone` that is not a valid IANA name

The script should read the `invalid_request_error` message and correct or drop the offending value. `user_location` still needs at least one of `city`, `region`, `country` or `timezone`.

```json
"user_location": { "type": "approximate", "country": "US", "timezone": "America/Los_Angeles" }
```